**Q: We hire in a few cities, so I was going to skip the location and just ask /comp-analysis for a general benchmark. That should be close enough, shouldn't it?**

The skill advises against it. The first tip in the /comp-analysis skill of Anthropic's HR plugin reads: "Always specify location for benchmarking. SF vs. Austin vs. London are very different." Location is also one of the five key variables in the skill's compensation framework, described as geographic pay adjustments, and the skill tells Claude to include location adjustments in its output. Its sample single-role question names a place too: "What should we pay a Senior Software Engineer in SF?" The skill is in the anthropics/knowledge-work-plugins repository.